An old sync tool at a print shop still talks to storage over plain HTTP, and every request it sends to one Amazon S3 bucket is refused, whatever permissions its user has. That bucket is customer-held storage for Enterprise Frontier Safeguards (EFS) on Claude Platform, and its bucket policy includes this statement:

```hcl
{
  Sid       = "RequireTls"
  Effect    = "Deny"
  Principal = "*"
  Action    = "s3:*"
  Resource  = [local.bucket_arn, "${local.bucket_arn}/*"]
  Condition = {
    Bool = { "aws:SecureTransport" = "false" }
  }
}
```

`RequireTls` denies `s3:*` on the bucket and its objects whenever `aws:SecureTransport` is `false`, so the tool must connect over TLS. The policy should not be edited after the apply.

There are five statements in all. Four deny with principal `*`: `NobodyHardDeletesSlabVersions`, `OnlyThisStacksAnthropicRoles`, `NoAnthropicRoleUnderAPath` and `RequireTls`. The fifth, `S3DeliversInventoryReports`, is the only one that allows.